Prerequisites for accepting Claude Managed Agents workload authorization grants (agent-identity JWTs, in beta by request) fall on two servers. The MCP server has to implement MCP authorization, use the streamable HTTP transport, and be reachable at a public `https` URL on the default port. The OAuth authorization server has to accept JWT bearer token requests as defined in RFC 7523, do so without client authentication, and let you inspect the JWT's header and claims.